**Q: I run third-party risk reviews. What should I ask providers of agent tools, and what do I do about free open-source ones?**

A: Before adoption, Anthropic's "Zero Trust for AI Agents" guide says to review a tool provider's security practices, update mechanisms, incident history and vulnerability response capabilities. Your process should explicitly ask suppliers how they are preparing for AI-accelerated exploit timelines and whether they are scanning their own code.

Free and open source software is included. Download it, assess the code directly and evaluate the provider. A large community and a long history of support indicate that the original author isn't directly an adversarial actor, but the guide cautions that another submitter could still insert malware.